A backend engineer is drafting a proposal to let teammates describe a change in plain words and have an agent write it somewhere separate from their own machines. Her manager asks whether any established company gets a real share of its code that way.

The Stripe episode of Office Hours with Boris Cherny, published on claude.com and featuring Stripe Chief Executive Officer Patrick Collison, supplies a number. According to the episode, about 36% of Stripe's pull requests now start as a prompt. A pull request is a proposed code change submitted for merging, and a prompt is the written instruction given to the model. Claude Code does the work in an isolated dev box, a separate development environment. She can cite both the approximate share and the isolated setup in her proposal.